The retiring-key setting, `CMA_STORE__CREDENTIALS_ENCRYPTION_KEYS_RETIRING`, carries the encryption key that a self-hosted Claude Managed Agents server had when a database backup was taken. Set it before starting the server on a restored database if you have rotated the key since that backup. The newest key stays in `CMA_STORE__CREDENTIALS_ENCRYPTION_KEY`, and both values belong in the server's Secret or `.env`:

```bash
CMA_STORE__CREDENTIALS_ENCRYPTION_KEY=<newest-key>
CMA_STORE__CREDENTIALS_ENCRYPTION_KEYS_RETIRING=<key-at-backup-time>
```